**Q: Our team runs Claude Fable 5 through Amazon Bedrock. Can we have the server switch to Opus 4.8 automatically when a request is blocked?**

Not currently. Server-side fallback, where the API itself retries a classifier-blocked Claude Fable 5 turn on another model, is available on the native Claude API and on Claude Platform on AWS. It is not currently available on Amazon Bedrock, Vertex AI, Microsoft Foundry or the Message Batches API. For those, use client-side fallback: the Anthropic SDKs for Python, TypeScript, Go, Java and C# ship a refusal-fallback middleware that retries a refused turn on a model such as Claude Opus 4.8. The middleware is also the option whenever you want the fallback logic to live in your client.